"5m cache writes," "1h cache writes" and "Cache hits and refreshes" are the three prompt caching rates in Claude API pricing. The "5m cache writes" rate is charged for writing a prompt prefix to the 5-minute prompt cache. The "1h cache writes" rate covers writing a prompt prefix to the 1-hour prompt cache. "Cache hits and refreshes" is what a developer pays for reading a prompt prefix from the cache, and that same read also refreshes the cached prefix.